**An approved attestation manager got a new email address. Will my allowlist cope?**

*Our list for the Security posture editor alert is a column of emails, which seemed easiest to read.*

Rebuild the list on user IDs. In Claude Compliance API Activity Feed activities, `actor.email_address` is the address the person had when the activity was recorded, so it may not match the address in your list. Key the allowlist on `actor.user_id` instead. Collect the `user_id` values of the people who manage Security posture attestations, keep them in your security information and event management (SIEM) system under a name such as `allowed_user_ids`, and test membership this way:

```sql
actor.type == "user_actor" AND actor.user_id IN allowed_user_ids
```

The sample rule negates that condition and also excludes a `system_actor`, so everyone else triggers the alert.